**Wait or fix something? Handling a conflict when promoting a plugin**

Some conflicts clear by themselves. If an upload or a second version switch is still running on the same Claude Enterprise plugin, trying again shortly is enough; the Plugins API signals this with a `409` lacking `error_code`. A name collision needs action. For a plugin in the library marketplace, one of the version's skills may share its name with a current organization skill. Delete that organization skill in claude.ai, upload a version that renames the skill, or serve a different version. `POST /v1/organizations/plugins/{plugin_id}` reports this case as `409 skill_name_taken`.